**What `query()` returns (TypeScript Agent SDK)**

In the TypeScript Agent SDK, published as `@anthropic-ai/claude-agent-sdk`, `query()` returns a `Query` object. `Query` extends `AsyncGenerator<SDKMessage, void>`, so it yields values of type `SDKMessage` as Claude Code's messages arrive, and it carries additional methods beyond those of a plain async generator. A `for await` loop reads the messages:

```typescript
import { query } from "@anthropic-ai/claude-agent-sdk";

for await (const message of query({ prompt: "Hello" })) {
  console.log(message);
}
```